**Q: We just finished a kickoff, my notes are a mess, and the scope is half-defined. Can Claude Cowork make a real plan out of this by tomorrow?**

Anthropic's Claude Cowork product guide shows this scenario with a marketing ops lead and a website redesign. The example prompt asks Claude Cowork to read `~/Projects/website-redesign/kickoff-notes.md` and turn it into a project plan with milestones, a task breakdown under each milestone, owners taken from the names in the notes, a rough timeline assuming a six-week delivery, and a risks section. Two files come back: a readable markdown plan for people and a structured CSV for your tracker. Where the kickoff notes were ambiguous, the guide says, Claude Cowork will flag it rather than inventing details.